**Choosing a host name for a model gateway used in Claude Security scans**

Pick a gateway host name whose DNS records are under your organization's control. Every IPv4 address behind that name will be reached, even a private one, by the relay in the GitHub Action of the Claude Security plugin for Claude Code. The name is part of the https URL set in the `model_base_url` input. As for the credential, a bearer token is the only form in which the action sends the key from `model_auth_token`.